**Turning on planning without execution in the Claude Agent SDK**

A single setting is enough to make a Python Claude Agent SDK agent plan its work instead of carrying it out. Once it is in place, the agent analyzes requirements and outlines steps but leaves files alone and runs no commands. Headless SDK applications were not yet fully adapted to this mode as of the Claude Cookbook chief of staff notebook from September 12, 2025. The parameter is `permission_mode`, and the value is `"plan"`:

```python
permission_mode="plan"
```